A backend engineer at a travel agency logs every reply his booking assistant gets from Claude. He measured one reply's identifier, sized a fixed-width database column to match, and added a pattern check that rejects anything shaped differently.

That design is fragile. A call to `POST /v1/messages` in the Claude Messages API returns a `Message` object, and its `id` is a unique string whose format and length may change over time. The `id` works as a key for the log row, but it belongs in a variable-length text column with no assumptions about its shape.

If he wants a sanity check that the response body is the expected object, the `type` field is the stable one: for Messages it is always `"message"`. In Python, on the parsed JSON body:

```python
assert response["type"] == "message"
log_key = response["id"]  # store as variable-length text
```